An app with a document index can get passages to Claude as search results in two ways: a custom tool returns them, or the app places them in the user's message up front. Both ways work in the Messages API. Only the first works in Managed Agents, the other Claude Platform API that supports the feature. In either API the passages travel as `search_result` content blocks.